**`type_` and `key` in the TypeScript computer toolset**

`type_` is how the computer use tool's `type` action is spelled as a method in Anthropic's TypeScript SDK, on a subclass of the beta class `BetaAbstractComputerToolset20260801`. It receives a `BetaComputerTypeInput` and enters `input.text` on the desktop. Its neighbor `key` keeps its plain name, receives a `BetaComputerKeyInput`, and presses `input.text`. The repeat count on that input is optional, so the method falls back to one press. `this.display` is your own wrapper around the desktop.

```typescript
protected override async type_(ctx: BetaToolsetCallContext, input: BetaComputerTypeInput): Promise<void> {
  await this.display.type(input.text);
}

protected override async key(ctx: BetaToolsetCallContext, input: BetaComputerKeyInput): Promise<void> {
  await this.display.press(input.text, input.repeat ?? 1);
}
```